**Decision guide: which advisor setup fits your Claude application?**

An advisor is a second model that the working model can consult. Claude Platform offers it in two places, and the configuration for one does not carry over to the other.

**You call the Messages API yourself.** Use the advisor tool, a server-side tool in beta. It is declared in `tools`, and in Python the call is `client.beta.messages.create(...)` with `betas=["advisor-tool-2026-03-01"]`. The equivalent header is `anthropic-beta: advisor-tool-2026-03-01`. Results come back in the response as `advisor_tool_result` blocks.

**You run sessions on Claude Managed Agents.** Do not write a tool definition. The advisor is a member named `advisor` inside the agent's `multiagent` block, with the shape `{"type": "enabled", "model": ...}`.

| Question | Advisor tool (beta) | Managed Agents advisor |
|---|---|---|
| Where is it configured? | An entry in `tools` | `advisor` in the agent's `multiagent` block |
| How does advice arrive? | `advisor_tool_result` blocks | Thread events on the session's event stream |

Check the options before porting a design to Managed Agents. The advisor there offers no `max_uses`, no `max_tokens` and no `caching`, so a plan that depends on any of those three settings has nowhere to express it. Consumer code changes too: a handler that scans for `advisor_tool_result` blocks has to be rewritten to read thread events from the event stream.

**You need knowledge to carry over between conversations.** That need is served by a different feature, the memory tool. It gives Claude a directory of files that it can create, read, update and delete, and those files persist from one session to the next.